Ask who manages a hostname's DNS records before marking it private in self-hosted Claude Managed Agents. That party can steer the server toward other private addresses on the network, so go ahead only if the records are yours. For an internal Model Context Protocol (MCP) server that passes this test, the settings file names the host twice under `mcp:`, and the change is then applied:

```yaml
mcp:
  allowed_hostnames:
    - mcp.internal.example.com
  private_hostnames:
    - mcp.internal.example.com
```

The first list, `allowed_hostnames`, admits the host, and `private_hostnames` lifts the default of connecting only at public addresses.